**Resources in the Model Context Protocol**

Resources are a feature of the Model Context Protocol (MCP) through which an MCP server exposes data to an application. The application can place that data directly in the prompt it sends to an AI model such as Claude, so no tool call is required to reach the information. A document held on the server, for instance, can be fetched as a resource and inserted into the prompt as context before the request goes to Claude.